**A result handler written for a single tool**

A game studio has Claude click through its launcher to test installs. The harness was written with one tool in mind, and the engineer adopting `computer_toolset_20260801`, the Computer Use toolset on Claude Platform, wonders which parts of it need attention.

Results are one such part: with this toolset they carry a `toolset_name`, so the code that deals with results has to account for that field. Setup has three further pieces to learn, namely configs, member tools (the tools that belong to the toolset) and batch actions.

The exact shapes are in the Computer Use documentation on platform.claude.com, which also has a part on API support that is worth checking first. If the studio's harness currently uses `computer_20251124`, the same page lists migration steps to `computer_toolset_20260801`.